The unified Claude experience for Claude Enterprise merges Claude chat and Claude Cowork into one Claude on web, desktop, and mobile. Five kinds of existing material carry over to it: chats, projects, connectors, skills, and plugins. Anthropic stated this when it made the unified experience generally available for Enterprise plans on October 23, 2026.